Bad cases, faulty scaffolding, mismeasured cost or latency, incorrect scoring and too little signal are five separate ways for a Claude API eval to mislead. Their checks are called, in the same order, task design, harness design, metrics hygiene, grader design, and the test of whether the eval can detect the change you are after. Taken together, these five groups make up an eval health audit.